**Refreshing srt's Windows profile read grant**

The Anthropic Sandbox Runtime's Windows (alpha) profile read grant covers some directories child by child rather than whole. Anything later created or replaced directly in one of them is unreadable until the grant runs again through `/sandbox install`, `windows-install`, `grantWindowsProfileRead()` or `srt-win profile grant`, and every sandbox session must be closed first. Examples are a tool installed afterwards under `%LOCALAPPDATA%\Programs`, an updated `node.exe` in `Programs\nodejs`, and a new shim in `%LOCALAPPDATA%\pnpm`. `initialize()` will not handle it, because it re-runs the grant only when the state is outdated or incomplete, and such a grant still reads as current.